`MaxTokens` on `anthropic.MessageNewParams` is a required field, but the Anthropic Go SDK does not verify that you set it. The library performs no check on required body or query fields, so an unset `MaxTokens` is sent as `0`. The Claude API can accept that value and return no output. Assign the field in each request you build:

```go
message, err := client.Messages.New(context.TODO(), anthropic.MessageNewParams{
	Model:     anthropic.ModelClaudeOpus5_6,
	MaxTokens: 1024,
	Messages:  messages,
})
```

Here `client` comes from `anthropic.NewClient()` and `messages` is a `[]anthropic.MessageParam`.